An operations lead at a legal practice is writing an internal guide to the tools her colleagues will see once a Lithuanian legal research plugin is added to Claude. She has covered the court and legislation searches and wants the exact names of the tools that deal with projects.

The Vasara plugin lists seven tools whose names refer to projects or insight grids. `select-project-or-grid` names both. `get-project-documents-list` and `get-project-document-content` concern a project's documents. Four more concern insight grids: `list-project-insight-grids`, `get-insight-grid-snapshot`, `calculate-insight-grid` and `query-insight-grid-cells`. Her guide can copy these names as written and add the two conditions stated for the plugin as a whole. Vasara is read-only, so it doesn't create, edit or submit anything, and it requires a free or paid Vasara account.